The Claude Tag analytics page (`claude.ai/analytics/claude-tag`), which reports on spend from Claude's work in Slack channels, refreshes once a day and is not a live view. Activity from today shows up tomorrow. At the turn of a month, the new month stays empty until its first complete day has passed, so a blank view at the very start of a month is expected behavior.